A dental office manager named Hye-jin has never written a line of code. Scheduling, billing follow-ups and supply orders fill her week, and she worried that a talk from an AI company would be pitched at engineers and leave her lost.

Anthropic's "Meet Claude Duet" webinar, scheduled for Dec 17, 2026, was aimed at people in her position. Anthropic described the session as being "for anyone with a lot on their plate who wants to make room for their best work," and stated that no technical background was needed. The subject was Claude Duet, an app for busy professionals in which Claude acts as a proactive agent. By Anthropic's stated criteria, Hye-jin's heavy workload put her in the intended audience, and her lack of technical training did not rule her out.